**Q: Found our customer on the eligibility list for Enterprise Frontier Safeguards (EFS) on Amazon Bedrock. How do I tell Anthropic, in Python?**

Create a user profile, the record that identifies the end customer to Anthropic, and include your attestation in the same call. It is a beta call in the Anthropic Python SDK:

```python
client = anthropic.Anthropic()

profile = client.beta.user_profiles.create(
    name="Example Co",
    policy_attestations={
        "efs_edc_20261119": {
            "type": "list",
            "eligibility_list_id": "elst_011CZkZEw1jJdr7oATSiWoB2",
        },
    },
    betas=["platform-efs-attestation-2026-11-05"],
)

print(profile.id)
```

Replace the sample `eligibility_list_id` with the ID of the list that you checked. The attestation sits under the key `efs_edc_20261119` with type `list`. Store the returned profile ID, which starts with `uprof_`, since you need it to link the customer's Bedrock project.